Leila has linked her accounting tools to Claude for her interior design studio, and one of the links looks able to send money. She asks whether Claude can finish the job once she approves the list of vendor bills.

Under the ap-processor skill in Anthropic's Small Business plugin, the answer is no. The skill stages bills and proposes payments, and the owner executes the payment in their bank or ledger. Its Payment Run reference states: "No payment is ever initiated here." The instruction holds even where a connector, the link between Claude and an outside tool, technically allows a payment to be started. In that case too, "the owner presses the button."

The skill accepts that this costs a little time and judges the boundary to be worth more than the two minutes that initiating would save. After approving the proposal, Leila opens her bank or ledger and pays the vendors.